Halfway through untangling a failing payment test, Marisol watched her coding session vanish. Her shell prompt came back with one line printed above it:

```text
Claude Code exited after an unrecoverable interface error (<error>).
```

Claude Code prints this message when its terminal interface hits an error that it can't recover from and the program exits. It can happen in either renderer, the classic one or the fullscreen one, and the parentheses hold the error itself.

Marisol's first impulse was to open a fresh session and retype an hour of explanation about the test. The recovery is shorter than that: start Claude Code again, and pick the conversation back up by running this command in the same directory she was working in:

```bash
claude --resume
```

If the message has a second sentence naming the fullscreen renderer, the error happened while that renderer was starting.